Beatriz maintains a Python gateway that sits between her company's apps and Claude. Over time she added three patches around version 0.52.0 of the Anthropic Python SDK: one to decide per call whether to follow a server's redirect, one to plug in her preferred HTTP library, and one to send files.

Client releases of the Anthropic Python SDK from mid-2025 cover each patch:

- Version 0.53.0 (2025-06-09) added the `follow_redirects` request option.
- Version 0.55.0 (2025-06-23) added support for aiohttp, the library she prefers.
- Version 0.61.0 (2025-08-05) added support for file upload requests.

Version 0.61.0 is the first release to follow all three. If Beatriz upgrades much further, she should plan for version 1.0.0 (2026-08-20), which upgraded the client to httpx2 and included some minor breaking changes.